**Q: This is my first hire. Once the candidates are ranked, why is Claude told not to name the one I should pick?**

The hiring-screener skill in Anthropic's small-business plugin tells Claude not to present a ranking as the hiring decision, and it gives "Marcus is your hire." as an example of what to avoid. The reason is that you, as the owner, have context no resume carries: a reference you trust, how the person fits the crew, or what happened in the interview room. According to the skill, presenting a ranking as a decision takes that away from you and puts the responsibility somewhere it does not belong. Its preferred handling lists the rubric scores, such as "Marcus 89, Dana 84, Priya 81," with evidence on each candidate.